**Reading process data and checking a Litmus Edge deployment with Claude**

A user may want Claude to read process data from a Litmus Edge deployment, both the real-time values and the historical record. The same user might also want Claude to look through devices and tags in DeviceHub, manage Digital Twins, or inspect the health of the system. One Claude marketplace listing claims to cover all of these tasks, and it adds that Claude can "reach the full Litmus SDK surface." The plugin described in that listing is Litmus MCP.